**When two MCP release cycles overlap, who is actually in charge? I can't tell whom to bother about what.**

It depends on which release you mean. Under SEP-3398, the Model Context Protocol (MCP) process proposal accepted on 2026-10-14, a primary and a secondary release manager coordinate each cycle, and successive cycles overlap by two months. During that overlap, the current secondary release manager also serves as primary for the following cycle. That person has two jobs at once: supporting stabilization of the current release, and leading next-cycle planning together with the incoming secondary. The outgoing primary does not step away when the overlap starts and remains accountable for the current release through publication.